Priya is building her first Claude Code plugin and has reached the part where she must tell a helper how to work without supervision. Her draft instructions are a single loose paragraph, and she wants a model to follow.

Anthropic's `anthropics/claude-plugins-official` GitHub repository has one. Its plugin-dev toolkit offers seven skills for building Claude Code plugins, and agent-development is the skill for creating autonomous agents. That skill carries a reference file titled "System Prompt Design Patterns":

```
plugins/plugin-dev/skills/agent-development/references/system-prompt-design.md
```

A system prompt is the text that sets an agent's role and way of working. The file describes itself as a "Complete guide to writing effective agent system prompts that enable autonomous, high-quality operation." Priya will find a core structure meant for every agent, followed by templates for particular kinds of agent.